**Someone told me read-only mode freezes Claude Tag completely, so our automated Slack configuration can never drift. True?**

That overstates it. Claude Tag read-only mode stops most manual changes to Claude Tag settings, not every one of them.

It exists because of how conflicting edits resolve. A setting written through the Claude Tag API, a beta available to Claude Enterprise organizations only, has no special priority: if a person later changes it in claude.ai or in Slack, the person's change wins because it came last. Read-only mode stops most of those edits. Since it isn't a complete lock, you can still use the API to audit Claude Tag settings and see which ones apply in a Slack channel or workspace.